The agent behind a choir's rehearsal planner puts the season schedule in a file. To get it out, the developer has been asking the agent to repeat the whole file in chat and then saving the reply by hand.

Claude Managed Agents lets the application fetch a session's files directly. In the Ruby SDK, `client.beta.files.list` receives the session ID as `scope_id` along with the beta flag `managed-agents-2026-04-01` in `betas`. `client.beta.files.download` then takes the ID of one listed file.

```ruby
files = client.beta.files.list(scope_id: "sesn_abc123", betas: ["managed-agents-2026-04-01"])
content = client.beta.files.download(files.data[0].id)
File.binwrite("output.txt", content.read)
```

Here `"sesn_abc123"` stands for the ID of the planner's session, the agent run whose files are wanted. `files.data[0]` is the first file in the list. `content.read` supplies the data, and `File.binwrite` writes it to `output.txt` on the local disk.